After an app update, Giorgos, who tracks his company's cloud spending, sees token use climb although staff send about as many messages as before.

Memory is one place to look. In Claude Desktop on third-party (3P), memory is the set of Markdown files where Claude records what it learns about a user. In Claude Desktop 20.24353.0 or later, Claude checks after an answer whether to save something to these files. Each check sends the conversation to the organization's inference provider again, which uses more tokens.

Turning off memory avoids that cost. An administrator does it for everyone by adding `mcp__memory` to the `disabledBuiltinTools` configuration key. Claude then neither reads nor saves notes in tasks, chats, and scheduled tasks, while existing notes stay on the device. The entry doesn't cover the memory that Claude Code keeps in Code sessions.